Over one long working session, a user might ask for a bug hunt, then a refactoring plan, then a review of the result, and want each handled as thoroughly as possible without saying so three times. Anthropic's Python example for the Claude API covers this case with `claude-opus-5-6`: for every substantive request, the model is directed to look over the task on its own and then delegate the pieces to parallel subagents as its default. This session-wide switch is called an orchestration mode.